Before connecting a repository to an agent on a self-hosted Claude Managed Agents server, find out who can commit to it, because each of those people can instruct the agent through skills stored in `.claude/skills`. Once you're satisfied, provide the HTTPS URL of the repository and an access token at session creation. Both go into a `github_repository` resource, which you use whether the code is on GitHub or on some other Git host.